**Decision guide: scaling down a Claude Team plan**

A Claude Team plan holds a total allocation of Standard seats and Premium seats, where Premium carries higher usage limits. The right way to scale down depends on the situation.

**Someone has left and a replacement is coming.** Remove the member. Removal brings no immediate credit or refund, and the seat becomes available for another member.

**Someone has left and the bill should drop.** Removing the member is not enough, because the bill falls only when the total seat allocation is reduced. An Owner or Primary Owner first frees the unwanted seats, if needed, by removing or reassigning members. In Organization settings > Organization and access, they click "Manage" under Total seats, then "Add or change seats," then the "-" next to the seat type. After "Next," they check the confirmation box and click "Confirm & purchase."

**One member no longer needs Premium.** Select "Standard" in that member's Tier dropdown in Organization settings > Members. The member will have lower usage limits.

**Several members no longer need Premium.** Leave the per-member Tier dropdown alone. Open Organization and access, click "Manage" under Total seats and "Add or change seats," and set both the Premium and Standard totals in a single submission. Premium may go below the number of members now assigned to it, and those members move onto Standard seats automatically at renewal. The Standard total cannot be lower than the current billable members.

Seat reductions and Premium-to-Standard moves take effect at the next renewal, which for annual plans is the annual renewal date. Neither produces a prorated refund when the change is submitted.